Teachers order a full term of lesson plans from a curriculum service, which saves each plan to a database. Nobody watches the text being written. The Rust developer still wrote an empty loop to read through the events, believing that it was needed to get the result.

The loop can go. In the Anthropic Rust SDK (beta), `accumulate()` makes a stream build the message in addition to returning events. It sits after `create_stream(params)` and before `.await`, and `final_message()` can then be called immediately:

```rust
let params = MessageCreateParams::builder()
    .model(Model::ClaudeOpus5_6)
    .max_tokens(64_000)
    .messages([question])
    .build();
let stream = client.messages().create_stream(params).accumulate().await?;
let message = stream.final_message().await?;
```

Streaming itself should stay. The SDK returns an error for replies with a large `max_tokens` value that aren't streamed, so this short form suits long output that has no live reader.